To read or modify one vault credential from Go, a request goes to /v1/vaults/{vault_id}/credentials/{credential_id}, and an `*anthropic.BetaManagedAgentsCredential` comes back in both cases. Reading uses GET, which the Anthropic Go SDK exposes in beta as `client.Beta.Vaults.Credentials.Get`. Modifying uses POST on that same path, exposed as `client.Beta.Vaults.Credentials.Update`. Each call needs the credential's ID and its matching params struct.

```go
// getParams is an anthropic.BetaVaultCredentialGetParams
current, err := client.Beta.Vaults.Credentials.Get(ctx, credentialID, getParams)

// updateParams is an anthropic.BetaVaultCredentialUpdateParams
updated, err := client.Beta.Vaults.Credentials.Update(ctx, credentialID, updateParams)
```